**Q: How do I estimate the output tokens that weren't reasoning? Claude Messages API.**

Subtract `thinking_tokens` from `output_tokens`. In the `usage` object of a Messages API response, `output_tokens` is the inclusive total used for billing, and `output_tokens_details.thinking_tokens` is the part spent on internal reasoning. Since `thinking_tokens` never exceeds `output_tokens`, the difference can't go negative.

This Python works on the parsed JSON response:

```python
usage = response["usage"]
details = usage.get("output_tokens_details")
if details is not None:
    non_reasoning = usage["output_tokens"] - details["thinking_tokens"]
```

With 1,200 output tokens and 900 thinking tokens, about 300 were non-reasoning output. Treat the result as an approximation, since `thinking_tokens` can be off from the model's exact generation count by a few tokens.